Cowork in the cloud and Dispatch, the Cowork agent that runs tasks in the background, share the same status on Claude Enterprise. Both are available to use, and neither is covered under Anthropic's Business Associate Agreement (BAA). Once an organization applies the HIPAA configuration to Claude Code (local mode) and Cowork (local mode), both features stop being available to its members.